Coefficient SuperAgent, a plugin in the Claude marketplace that answers questions about company data, makes three claims about access and security in its listing. It enforces source-level access for every user. It keeps an audit log that covers every question and every answer. The listing also states "SOC 2 Type II" under its "Enterprise ready" heading.